"I only know the team as 'Tournament Desk'. What do I put in the URL?" asks a developer at an esports league, who wants one team to receive a bracket-scheduling Claude plugin.

The Plugins API identifies a group by an ID prefixed `rbac_group_`. Look it up first, then use it as `{target}`:

```
GET    /v1/organizations/rbac_groups
POST   /v1/organizations/plugins/{plugin_id}/installation_settings/{target}
DELETE /v1/organizations/plugins/{plugin_id}/installation_settings/{target}
```

The lookup needs the `read:rbac_groups` scope. The `POST` gives the group its own installation setting, which controls who can use an organization-owned plugin. The `DELETE` removes that setting, after which the group follows the organization again. Both of these calls need `write:plugins`.

All of this uses an Enterprise Admin API key. Only Claude Enterprise organizations have the Plugins API, and it is not offered to Claude Console organizations or where HIPAA readiness is enabled.